Model Context Protocol (MCP) was described by Justin Watts, Distinguished Engineer at TELUS, as "the most transformative technology to impact TELUS in decades." According to Anthropic's customer story, MCP enables Claude to connect TELUS business systems that were previously incompatible. This removes complex integration work that would otherwise have made the AI solutions built by TELUS teams impossible.